Risk escalation, renewal playbooks, QBR prep and expansion plays are the four uses named for autonomous workflows that run over several steps with Claude and Gainsight CS data. The claim comes from a Claude marketplace listing, which says it powers these multi-step workflows by connecting Claude directly to Gainsight CS. That listing is called Gainsight (CS).